**Decision guide: recovering from a Claude Tag API channel setup error**

Use this guide when a request to set up a Slack channel through the Claude Tag API (beta, Claude Enterprise organizations only) returns a code beginning with `slack_channel_set_up_`. Read the code from `error.details.error_code`, then choose a recovery.

| Code | Status | State afterward | Recovery |
| --- | --- | --- | --- |
| `slack_channel_set_up_settings_refused` | `400` | Set up, nothing stored | Correct the setting, then change the channel's settings or resend setup |
| `slack_channel_set_up_environment_not_found` | `404` | Set up, nothing stored | Correct the environment setting, then change the channel's settings or resend setup |
| `slack_channel_set_up_settings_conflict` | `409` | No setting stored, apart from the reply mode exception; the channel might be removed or replaced | Resend setup if you still need it |

**Was your input at fault?** The first two codes point to a value in the request. A refused setting produces a message shaped like `settings.{setting}: {reason}`. A missing environment produces "settings.environment_id: names no environment the organization can use". Fix the value before trying either recovery path.

**Did something else change at the same time?** The `409` code means that another change overlapped your request. Its message takes one of three forms:

- "the settings changed while this request ran; read them again and retry"
- "the place was removed while this request ran; read it again and retry"
- "the channel changed while this request ran"

In these messages, "place" means a channel or workspace.

**Can you trust the returned channel ID?** After the `400` or the `404`, the channel stays set up, so changing its settings is a valid route. After the `409`, the overlapping change might have removed or replaced the channel, so do not depend on the ID in the response.